**We route model traffic through a gateway. I figured I'd just point `ANTHROPIC_BASE_URL` at it for my local sessions in Claude Desktop's Code tab, but that does nothing. How is this supposed to work?**

Setting that variable isn't the way to reach a gateway from Desktop. `ANTHROPIC_BASE_URL` is one of the variables Claude Desktop sets itself: while you're signed in with a Claude account, a local session receives Anthropic's API host as its value. Putting your gateway address in a settings file won't help, because Claude Code ignores a settings-file value for this variable in a local session.

For a gateway, set up Desktop's third-party inference configuration.